An employee looking for the company's managed Claude app on an iPhone or iPad should look for the listing "Claude Intune," found in the App Store or the Company Portal. The download comes only after the IT team has finished setup. Signing in follows, using Microsoft and the company's single sign-on (SSO). The product behind that listing is Anthropic's Claude for Intune.